**Removing an `sshHostCommands` entry or changing its `id`**

An `sshHostCommands` entry lets Claude Desktop create remote machines with your tool, and its `id` field is set in the entry, for example `"id": "devbox"`. Removing the entry or changing its `id` doesn't remove the sessions on the machines it made. Those sessions remain, so Desktop can still connect to the machines. Each user still has to archive their own sessions.